**Q: I assume that if I don't name any accounts, the Common Room watchlist just defaults to my own book. Is that correct?**

Yes. Step 0 of the watchlist skill in the Common Room plugin fetches the `Me` object and defines the watchlist as accounts, champions or both. For accounts, the default is "My Segments" or the accounts the seller owns. You can override that by naming a segment or supplying a list of domains.

Accounts are then sorted by the lead score that the seller uses for accounts. Claude is told to list the available scores with objectType LeadScore. If the right one isn't obvious, it asks once and reuses that answer afterward.